**We're on Claude Enterprise. I assumed anyone could push a skill out to the whole company. Is that right, or do I have to share it person by person?**

Neither is quite right. On Claude Team and Enterprise plans there are two routes for a skill, which is a saved set of instructions for one task: share it with specific people, or publish it to your organization. Publishing is not open to everyone by default assumption, since it works only if your admin allows it. Both routes also require that skill sharing isn't off for your organization. If sharing is on but your admin doesn't permit publishing, you can still share a skill such as `/first-week-plan` with the colleagues who need it.